**The Owner reports that your CA isn't active**

During a server certificate check on an MCP tunnel in Claude Enterprise, an Owner may report that your certificate authority (CA) isn't active. Requests fail in that state, so find out the reason before going further, because it decides the fix. If the CA expired, or if it was revoked, replace the CA. If it has never been put on the tunnel at all, add the CA.